**Q: How does Claude decide whether to use one of my Skills? I figured it reads every file at the start of each chat.**

It doesn't read everything up front. Claude Skills use progressive disclosure, which means content loads in stages as it becomes relevant. When Claude works on a task, it first scans each Skill's metadata, the description at the top, to see whether the Skill applies. Claude loads the full instructions only if the Skill matches the task. Reference files come last and load only when they are actually needed. For a design skill, a request for a presentation could match the description and bring in the instructions, while a technique catalog stays unloaded until Claude has to choose techniques.